Say your Claude Enterprise MCP tunnel install is named `tools-tunnel` and is managed with Argo CD. In a certificate authority (CA) replacement, you write `tools-tunnel` wherever a step or command shows `mcp-tunnel`, on linked pages too, and you take the Helm instructions for any step lacking an Argo CD version. That Helm fallback also covers `kubectl apply` and Kustomize. Absent a step's own direction, Helm reads `values.yaml` under the default name `mcp-tunnel`, and the working location for Docker Compose is the install's deployment directory.